**Is there a quick rule for ruling out subagents before I spend a week building a Claude orchestrator?**

Ask two questions about the work. Is it one dependent chain, where each step needs the last? Does it fit in a single context without a long cost tail? A yes to either makes an orchestrator, a frontier model delegating to cheaper workers, a poor fit. For such work, the orchestrator's model alone at lower effort came out ahead in every case Anthropic measured on earlier models: the harder BrowseComp set and DeepWideSearch.

Delegation won in only two situations. One was routine work with a long cost tail (an easy slice of BrowseComp, on earlier models). The other was work larger than one context window (an internal defect-search benchmark).